By itself, a newly added Claude for Government organization can keep spending up to the balance of its billing account (the pool of credits and seats it draws on), because that balance is the only limit when nothing else is set. A tenant administrator who wants a tighter limit for that organization goes to the Billing page and puts a spend cap on it.